**The `rbac_group_name` field in Get Project Usage**

`rbac_group_name` is the resolved display name of an RBAC (role-based access control) group in rows from the Claude API's beta Get Project Usage endpoint (`GET /v1/organizations/analytics/projects`). It accompanies `rbac_group_id`, which appears in requests grouped by that dimension, when name resolution is available. The value is null if the group has been deleted or its name could not be resolved. In every case `rbac_group_id` remains the stable key. Access requires a Claude Enterprise plan and an API key with the `read:analytics` scope.